The quote-build skill of Claude for Manufacturing reads two true-or-false flags on the intake form. When `recommendation_provisional` is true, answers were still outstanding at the time the inquiry was scored; Claude quotes if the estimator says to and carries the outstanding questions onto the assumptions list, because the price rests on them. When `hard_disqualifier_stopped` is true, the plant cannot build the job as specified; Claude quotes only on an explicit override and puts the disqualifying constraint on the exclusions list.